Claude Models on Google Cloud (Anthropic managed) has a longer list of supported types in the Anthropic Terraform provider than Claude Platform on AWS does. It includes every resource and data source on the AWS list, such as `anthropic_workspace`, `anthropic_beta_agent`, `anthropic_skill`, and `anthropic_models`, and adds three:

* the `anthropic_beta_deployment` resource, which calls a beta API
* the `anthropic_rate_limits` data source
* the `anthropic_workspace_rate_limits` data source

None of these three appears among the types usable on Claude Platform on AWS.